**Intern here, added to our company's Claude Console org this week. Should I check anything before I try to generate a key for the Claude API?**

Yes, find out whether your role lets you create one. A Developer API key, the secret your code uses to call Claude, can only be created by someone whose role allows it, so confirm that first.

The API keys page at `platform.claude.com/keys/api-keys` gives you a visible hint. If the **Create key** button is missing or disabled there, either of two things might be behind it: your role doesn't permit key creation, or an organization admin has turned key creation off. The second cause is an admin's setting, so it can apply even when your role looks right.